The Anthropic Computer Use Demo is, by its README's description, a deliberately minimal, containerized reference. It shows the essential agent loop running against a Linux desktop in Docker with X11 and VNC. The demo's components are weakly separated. The agent loop runs inside the same container that Claude is controlling, it can be used by only one session at a time, and it must be restarted or reset between sessions if necessary.